**Q: Credentials are already in CI/CD variables. What else should I lock down for Claude Code jobs in GitLab, and can its MRs skip review?**

Don't skip review. Treat the merge requests (MRs) that Claude Code opens like those of any other contributor. The job runs in your own GitLab runners with your branch protection and approvals.

Two limits on the job itself are also recommended for Claude Code in GitLab CI/CD:

- Limit job permissions, so that the job has only the access its task needs.
- Limit network egress, meaning the outbound connections the job can make.

These sit alongside keeping API keys and cloud credentials out of the repository. The integration is in beta and is maintained by GitLab.